A developer building a language-tutoring chat app notices that each lesson turn gets slower and pricier, because the whole transcript is resent and processed again with every reply. Prompt caching in the Claude Messages API addresses this by letting the API resume from a stored prefix of the prompt. To cache a growing conversation with explicit breakpoints, meaning `cache_control` markers on individual content blocks, the app marks the final block of the final message on every turn. Each request then extends the cached history, and the tutor keeps its context without working through the same text repeatedly. In the Python SDK:

```python
response = client.messages.create(
    model="claude-opus-5-6",
    max_tokens=1024,
    messages=[
        # ...lesson so far
        {
            "role": "user",
            "content": [
                {
                    "type": "text",
                    "text": "Quiz me on the past tense.",
                    "cache_control": {"type": "ephemeral"},
                }
            ],
        },
    ],
)
```

On the following turn, the marker goes on the newest message's last block.